An AWS administrator writing a policy for a Safety Case review tool should know that the grant spans all workspaces, which is a reason to hand it out sparingly. On Claude Platform on AWS, the tool's IAM principal signs in with AWS credentials and needs the two AWS STS actions demanded of any caller, plus the IAM actions for Safety Cases. With those allowed and the Compliance API turned on, it can use the beta Safety Cases API.